The first new object under `safeguards-data/slab/` sets the clock for going live with an Enterprise Frontier Safeguards (EFS, beta) workspace on Claude Models on Google Cloud (Anthropic managed). The path sits in your organization's folder of the bucket. Note when that object lands, add 10 minutes, and send only test requests until that time. If it lands at 14:05, real traffic waits until 14:15. The method fails when a different workspace already sends data to the same bucket; then ask your Anthropic account team before any real traffic goes out.